Next to the search box of a hiking trail directory, Claude suggests a better phrasing of the visitor's query. That one call has to give up fast, while the same Ruby app's other Claude calls, which write trail descriptions, should keep their usual allowance.

In the Anthropic Ruby SDK, a limit for a single call goes under `request_options`, measured in seconds. The client's default stays untouched:

```ruby
anthropic.messages.create(
  max_tokens: 1024,
  messages: [{role: "user", content: "Hello, Claude"}],
  model: :"claude-opus-5-6",
  request_options: {timeout: 5}
)
```

When time runs out, the SDK raises `Anthropic::Errors::APITimeoutError`, which the app can rescue in order to show results without a suggestion. Requests that time out are retried by default, up to two times. To allow only one attempt, the developer adds `max_retries: 0` to the same `request_options` hash.